**Drill-down recipe: turning row values into filters**

A common pattern with the legacy Claude Enterprise report `GET /v1/organizations/analytics/usage_report` is to group first, pick an interesting row, and then filter on its value. The endpoint needs an API key with the `read:analytics` scope, and new integrations should use `GET /v1/organizations/analytics/usage`.

Two fields feed straight back into a filter. `model` is a model name in the form that `models[]` accepts, such as `claude-opus-5-5`. `rbac_group_id`, the RBAC group (team) that the usage is attributed to, uses the tagged `rbac_group_...` spelling. The activity resources use that same ID, and it round-trips as an `rbac_group_ids[]` value.

```bash
curl -G https://api.anthropic.com/v1/organizations/analytics/usage_report \
    -H 'anthropic-version: 2026-10-21' \
    -H "Authorization: Bearer $ANTHROPIC_API_KEY" \
    -d 'starting_at=2026-09-01T00:00:00Z' \
    -d 'models[]=claude-opus-5-5' \
    -d 'rbac_group_ids[]=rbac_group_012rppKaSVsmTo6NqRDXQXNF'
```

Null values on grouped rows need separate thought:

- A null `inference_geo` (otherwise `global` or `us`) means that the region is unset. `inference_geos[]=not_available` matches those rows.
- A null `rbac_group_id` marks the single unassigned row, covering users who were in no group on that UTC day. Usage with no group attribution never matches `rbac_group_ids[]`.
- A null `model` marks usage or cost that isn't attributed to a specific model, such as code execution or some flat fees.
- A null `context_window` (otherwise the pricing tier `0-200k` or `200k-1M`) marks a row with no tier, such as code execution.

One `product` value has a condition attached. `chat_cowork_unified` stands for Chat and Cowork unified, which is Cowork's features inside claude.ai chat. Chat and Cowork usage by members who have it turned on is reported there instead of under `chat` or `cowork`, and the value is accepted as a filter only where Chat and Cowork unified is available.